A developer maintaining a translation service has used several generations of Claude over the years. Her notes on each model are scattered across bookmarks, and she wants one place that points to Anthropic's detailed write-up for every model she has shipped with.

The Model cards page of the Claude Platform documentation is that index. It lives at https://platform.claude.com/docs/en/resources/overview and collects links to system cards and model cards, the documents in which Anthropic gives detailed documentation for Claude models. The list reaches from Claude 2 at the oldest end to Claude Opus 5.6 and Claude Sonnet 5.6 at the top. She can replace her bookmarks with this one address, find the entry named after each model, and follow its link to the full document.